**Before I file an access request for fast mode on the Claude API, could we already have it? And how would I track usage afterward?**

You might. Some Claude models come with a default fast mode rate limit, and for those you don't need to request access, provided your organization is on a usage tier that qualifies. This doesn't cover every model or tier. To see your limits, open the Rate limits page in the Claude Console (`platform.claude.com/spending/rate-limits`). Once you are sending requests with `speed: "fast"`, read the `anthropic-fast-*` response headers to track usage against those limits, which are separate from standard rate limits. Fast mode isn't available on Claude Platform on AWS.